# Five mistaken assumptions about the Claude Opus 4.5 and Claude Sonnet 4.5 retirements

A deprecated Claude model still answers requests until its retirement date, and a retired one fails them.

**"The ID without a date is safe."** It names the same model. When Anthropic retired `claude-sonnet-4-5-20250929` on Anthropic-operated platforms on November 30, 2026, after deprecating it on September 30, 2026, `claude-sonnet-4-5` went with it. Likewise, the November 23, 2026 deprecation of `claude-opus-4-5-20251101`, which set a Claude API retirement date of January 22, 2027, included `claude-opus-4-5`.

**"Claude Sonnet 4.5 disappeared everywhere."** After November 30, 2026, it remained available, in deprecated status, on Amazon Bedrock (`bedrock-runtime`), a partner-operated platform. Deprecated models are likely to be less reliable than active ones.

**"All Microsoft Foundry customers got an extra month of Claude Opus 4.5."** The February 22, 2027 date was reserved for Azure subscriptions that sent requests to the model before January 22, 2027. The rest were assigned January 22, 2027.

**"Both models have a choice of two recommended replacements."** Claude Sonnet 4.5 has one, `claude-sonnet-5-6`. Claude Opus 4.5 has two, `claude-opus-5-6` and `claude-opus-5-5`.

**"The two Opus replacements were recommended equally."** Anthropic's November 23, 2026 notice told users to move to Claude Opus 5.6, and to take Claude Opus 5.5 instead if their organization can't meet Claude Opus 5.6's data retention requirement. The migration work overlaps: most changes in the Claude Opus 5.6 migration guide, though not all, also apply to Claude Opus 5.5.